XO Medtech is a plugin listed in the Claude marketplace. It lets users work their XO Medtech campaigns from their AI assistant. The listing names five kinds of work: planning outreach, drafting in the user's own voice, running the daily to-do list, sending approved contacts to the user's CRM, and checking campaign health.